**Q: When is it worth spelling out steps for Claude instead of only describing the result I want?**

Describing the result with quality guidelines, a list of qualities the output should have, works well for most prompts. Consider adding process steps, which are specific steps for Claude to follow, when you're dealing with:

- Troubleshooting hard problems
- Decision making
- Critical thinking
- Any time you want to force Claude to consider a "wider" view

A decision report on why a sales team's numbers fell 30% is a typical case, since steps can make sure Claude covers several angles instead of stopping at the first obvious explanation. Steps don't have to replace your guidelines, and the two can appear in the same prompt.